**Q: Am I right that the threat model in Anthropic's find-and-fix loop gets used twice, once while scanning and again while sorting the results?**

Yes. Anthropic's guide "Using LLMs to secure source code" (May 27, 2026) puts the threat model to work in two steps of the loop. During discovery, when models search the source for vulnerabilities, it serves as scope: you use it to partition the code, prioritize targets and skip what is out of scope. That helps with large codebases you cannot scan entirely. During triage, when findings are deduplicated, rated and prioritized, it serves as a filter: after scanning broadly, you use it to better calibrate severity to your own system and environment.